**Q: At what debt levels do the leverage metrics go from green to yellow to red in Anthropic's 3-statement-model skill?**

The formatting reference of the 3-statement-model skill, in the GitHub repository anthropics/financial-services, sets color thresholds for three leverage metrics. EBITDA stands for earnings before interest, taxes, depreciation and amortization.

| Metric | Green | Yellow | Red |
|---|---|---|---|
| Total Debt / EBITDA | < 2.5x | 2.5x-4.0x | > 4.0x |
| Net Debt / EBITDA | < 2.0x | 2.0x-3.5x | > 3.5x |
| Debt / Total Cap | < 40% | 40%-60% | > 60% |

For all three, lower values are green and higher values are red. The two EBITDA multiples use different cutoffs: a reading of 3.8x is yellow for Total Debt / EBITDA and red for Net Debt / EBITDA.